**Q: Am I right that dpa-review treats a customer's very short deletion deadline as something a processor can't really meet?**

Yes. The dpa-review skill in Anthropic's claude-for-legal privacy-legal plugin says that deletion on a very short timeline is impossible for a processor because of backup and log retention. When a customer's Data Processing Agreement asks for it, the skill tells Claude to do two things: apply the team's playbook position on deletion on termination, and document a backup rotation carveout, an exception covering data that remains in backups until they rotate. The skill fixes no number of days itself, since the specific position comes from the DPA playbook in the plugin's config CLAUDE.md.